**`stop_reason: "refusal"` on Claude Opus 5.6**

`stop_reason: "refusal"` is the value that the Claude API returns when a safety classifier stops Claude Opus 5.6. It arrives in a normal response. If the refusal has a category, a second field names it: `stop_details.category`. The Java and PHP SDKs spell that field `stopDetails.category`, and the C# and Go SDKs spell it `StopDetails.Category`.